**Where do I obtain a token before starting a resumable turn? Is there an endpoint that issues one?**

You start without one. With Resumable Messages (beta), the resumption token comes from a paused response, so the opening request has none. That request needs two things: the beta header `resumption-2026-10-08` and the body field `"resumption": {"type": "enabled"}`. In the Python SDK, the header goes in `betas`:

```python
from anthropic import Anthropic

client = Anthropic()

with client.beta.messages.stream(
    model="claude-opus-5-6",
    max_tokens=32768,
    messages=[{"role": "user", "content": "Write a 20,000-word guide to SQL indexes."}],
    resumption={"type": "enabled"},
    betas=["resumption-2026-10-08"],
) as stream:
    response = stream.get_final_message()

print(response.stop_details)
```

If the turn pauses with a token, it appears in `stop_details.resumption`, and only the next request carries it.